A developer at a software company is asked to build a support agent that searches old tickets, finds related customers and checks with a human before doing anything risky. He comes across the Claude Cookbook recipe on MongoDB Atlas and Claude Managed Agents, sees "fraud review" in the title, and nearly closes the tab.

The recipe still fits his job. Fraud review is only the worked example, and the patterns are vertical-agnostic, meaning they aren't tied to one industry. By swapping the collection and the tools, the same shape serves a support, research or operations agent.

For him, that means pointing at a tickets collection instead of transactions and writing custom tools for support work. The rest carries over: vector, full-text, hybrid and graph retrieval, the native `requires_action` pause for a human, and one Atlas cluster holding decisions and the audit trail.